**Code review: moving the Claude Code GitHub Action to Microsoft Foundry**

The pull request aims to route inference through Microsoft Foundry. It sets this input in the `anthropics/claude-code-action` step:

```yaml
with:
  use_vertex: "true"
```

**Comment 1: wrong provider input.** `use_vertex` selects Google Cloud's Agent Platform, and `use_bedrock` selects Amazon Bedrock. One input in the `with:` block chooses the provider, and for Foundry it is this:

```yaml
with:
  use_foundry: "true"
```

**Comment 2: confirm the deployment.** Running the action through Foundry requires a Foundry resource with a Claude model deployment. Please confirm that the resource exists before merging.

**Comment 3: the Azure trust configuration is not described.** Register a Microsoft Entra application and add a federated identity credential that trusts the tokens GitHub issues to this repository. A user-assigned managed identity works in place of the application, and both have a client ID. Assign it the `Foundry User` role on the Foundry resource.

**Comment 4: three secrets are needed.** Add the client ID as `AZURE_CLIENT_ID`, the tenant ID as `AZURE_TENANT_ID`, and the subscription ID as `AZURE_SUBSCRIPTION_ID`.

**Comment 5: who can do this work?** Adding secrets and installing a GitHub App take admin access to the repository. The Azure side takes permission to create identity resources in the cloud account, which on Azure means Microsoft Entra applications.